A federation rule's `oauth_scope` is enforced on Claude API requests made with a Workload Identity Federation access token, the short-lived token minted from an identity provider's JWT. A call to an endpoint that the scope does not cover returns HTTP 403. For example, `workspace:developer` covers only non-administrative endpoints in the rule's workspace, so a token with that scope gets a 403 from the Admin API.